The tool helpers beta launched on September 17, 2025 for two Claude API client SDKs, Python and TypeScript. Tool helpers simplified the creation and execution of tools. They had two named parts: type-safe input validation, and a tool runner that automated tool handling in conversations.